An open-source maintainer has written a small bash script that logs activity and passes input along to another program. Now she needs Claude Code to run it around her existing check on shell commands. The check is a hook, a command configured in a JSON settings file to run on a session event. Anthropic's December 2025 article on configuring Claude Code hooks says to prepend the wrapper, which it calls `log-wrapper.sh`, to the tool call in the hook's `command` field:

```json
{
  "hooks": {
    "PreToolUse": [
      {
        "matcher": "Bash",
        "hooks": [
          {
            "type": "command",
            "command": "log-wrapper.sh your-tool-command.py"
          }
        ]
      }
    ]
  }
}
```

The matcher `"Bash"` filters this PreToolUse hook to the Bash tool, and matchers are case sensitive. She replaces the placeholder `your-tool-command.py` with her own script, which the wrapper receives as its first argument and runs.